**How does `aia-generation` keep separate matters apart, and where do the files go?**

The skill, in the ai-governance-legal plugin of anthropics/claude-for-legal, checks `## Matter workspaces` in the practice-level CLAUDE.md. `Enabled` is `✗` by default for in-house users, and then practice-level context is used. If workspaces are enabled with no active matter, Claude asks you to say `practice-level` or run:

```
/ai-governance-legal:matter-workspace switch <slug>
```

It loads the active matter's `matter.md` for matter-specific context and overrides, and writes outputs to `~/.claude/plugins/config/claude-for-legal/ai-governance-legal/matters/<matter-slug>/`. The skill tells Claude never to read another matter's files unless `Cross-matter context` is `on`.